Results that Claude Desktop or its Windows VM service decides, namely `switched_off` and `refused_host`, can be told apart from all other EDR (endpoint detection and response) install results by a `false` in `guest_reported`. A `true` there doesn't guarantee that Claude's virtual machine replied, since an `unknown` result with no answer from the VM is also marked `true`. The length of the run, in milliseconds, appears on completed events and on failed events of kind `script_failed` or `unknown`, under the name `duration_ms`.